**Decision guide: an item's sales have moved or stopped**

The inventory-planner skill in Anthropic's small-business plugin (anthropics/knowledge-work-plugins) compares each item's 7-day velocity with its 28-day velocity, both in units sold per day. These questions show how it tells Claude to proceed.

**Are the two rates about the same?** The item is steady. Plan on the 28-day rate.

**Is the 7-day rate far above the 28-day rate?** Demand may be rising, or one bulk order may have landed. Check the order detail first.

**Is it far below?** Demand may be cooling, or the shelf may have emptied mid-week. Confirm that stock was available all week. If it was not, compute velocity as units sold ÷ days the item was actually available. Zero-stock days do not show zero demand, and counting them permanently under-orders the items that keep running out.

**Is the 7-day rate zero while the 28-day rate is positive?** The item stopped selling or stocked out. Review stock history before calling it dead.

**Is velocity zero?** Skip the days-of-cover calculation. Division by zero yields an error or an absurd number, and an item that is not selling is not running out. It goes straight to the slow-mover list, with the cash tied up in it, unless the next question applies.

**Has the owner named a season for the item or its category?** Then the zero-velocity item goes on a dated watch list instead. The entry records the item, the owner's season start date, and a decide-by date equal to the season start minus the lead time. A season is never inferred from a quiet month or from what the product sounds like. If the decide-by date comes with still no sales history, Claude is to ask, not to size an order from a season that has not started.